Progressive-disclosure techniques, which lower Claude API input tokens by sending what a task needs and letting the model fetch the rest, each come with a skip-when condition: a description of when the technique should not be used. Moving a large reference document behind a tool is skipped when most calls consult most of it, because a document in the cached prefix is cheap, or when the eval shows misses on cases that hinge on rules the model now has to look for.